**Python snippet for EFS bucket status, plus the possible values?**

The Admin API keeps the status on the External Storage, which is Anthropic's record of your customer-owned bucket for Enterprise Frontier Safeguards (EFS, in beta), not the bucket itself. Retrieve it by ID with the Python SDK:

```python
client = anthropic.Anthropic()

storage = client.beta.organization.external_storage.retrieve(
    "estrg_01SDCCSbTxrXDpWc1phhtcfK"
)

print(f"status: {storage.status.type}")
```

`status.type` is one of four values: `pending_configuration`, `available`, `active`, or `draining`. Be careful with `active`. It means that at least one workspace is set to use the bucket, and it can show before objects arrive there, so it doesn't prove that data is being stored.